**Q: How do I search Sentry issues over the API, and which knobs do I have for sorting and time range?**

The `sentry-api` skill reference in Anthropic's claude-tag-plugins repository gives two entry points that share one query grammar, one org-wide and one per project:

```
GET /api/0/organizations/{org}/issues/
GET /api/0/projects/{org}/{project}/issues/
```

The search string goes in `query`. The `sort` parameter takes `date`, `new`, `freq`, `user`, `trends`, `inbox` or `recommended`. For time range, `statsPeriod` takes values such as `24h` or `14d`, and ISO-8601 `start` and `end` are the alternative to it. Both `project` (a numeric ID or slug) and `environment` can be repeated. The list also takes `cursor` and `limit`, and `limit` is at most 100. Adding `shortIdLookup=1` allows bare short IDs in `query`.